The Claude API places three runtime constraints on an Agent Skill, a package of instructions and optional scripts that Claude uses when relevant:

* **No network access:** the Skill cannot reach the internet or call external APIs.
* **No runtime package installation:** new packages cannot be installed during execution, so only pre-installed ones are usable.
* **Pre-configured dependencies only:** the code execution tool documentation lists which packages are available.

These rules are specific to the Claude API, and claude.ai and Claude Code have their own.